# Pairing session: three early snags with Sign in with Claude in Python

Two developers sat down to wire up Sign in with Claude, a Beta Service (prerelease software that can change and might not be suitable for production use).

**Looking for a client library.** Noor searched for an SDK method that would call `auth.claude.com`. Eli pointed out that no SDK covers that host, so the integration talks to it over HTTP. They installed `httpx` and `authlib` and wrote the constants by hand:

```python
AUTH = "https://auth.claude.com"
CLIENT_ID = "clid_01ABcDeFgHiJkLmNoPqRsTuV"
REDIRECT_URI = "https://app.example.com/claude/callback"
```

Eli flagged the second line as a sample. Their own client ID would come from platform.claude.com after they registered the OAuth app.

**Putting a token in the variable.** Their app authenticates with a client assertion, a short-lived JSON Web Token (JWT) from their identity provider. Noor pasted the JWT into `CLIENT_ASSERTION_FILE`. That variable is meant to hold the path of the file that contains the JWT, so she replaced the token with the path.

**Reading the file once.** Noor's next draft loaded the token at import time:

```python
import os
from pathlib import Path

ASSERTION = Path(os.environ["CLIENT_ASSERTION_FILE"]).read_text().strip()
```

Eli explained that the file rotates, so a value captured at startup would not follow the rotation. They moved the read into a function that opens the file on every call:

```python
def client_assertion() -> str:
    return Path(os.environ["CLIENT_ASSERTION_FILE"]).read_text().strip()
```

Before stopping, they confirmed that the JWT's `aud` claim matched the **Expected audience** on the app's **Client authentication** tab.